**The current version of our agent no longer lists an old subagent. When we shut off its grant access, can that subagent be skipped?**

Include it. When you stop access under a workload authorization grant (a beta feature of self-hosted Claude Managed Agents that gets each agent its own OAuth token), the steps cover each subagent that any version of the agent lists, not only the newest version. Remove the MCP server's entries and toolsets from the agent and from all of those subagents. New calls under the grant fail from then on, although a call already in progress can still finish. Next, have the authorization server refuse the agent and the same subagents, and revoke their tokens. A server restart and the revocation of other vault credentials follow.